**Q: We already have a CLAUDE.md. Why would Code Review need a REVIEW.md too, and should I copy our project notes into it?**

Don't copy them, because the two files have different jobs. `CLAUDE.md` holds project instructions that Claude Code reads for every task, and reviews are among those tasks. `REVIEW.md` is for reviews alone: it tells Code Review what your team wants flagged, at what severity, and what to skip.

Keep `REVIEW.md` to instructions that change review behavior, and leave general project context in `CLAUDE.md`. A line such as "Report at most five Nits per review" changes what a review posts, so it belongs in `REVIEW.md`. Background on the project stays where you already have it.